**How to Document Contact Attempts for a Trial Participant Who Stops Attending**

This procedure follows what the clinical-trial-protocol skill, published in Anthropic's anthropics/healthcare repository, has Claude write into protocol subsection 7.3 during Step 3. That subsection runs about 20 lines and covers loss to follow-up (LTFU), meaning a participant who misses scheduled study visits and remains unreachable despite documented attempts.

1. **Plan at least 3 attempts.** Three documented attempts is the minimum, and they must use different methods.
2. **Spread them out.** The attempts are made over at least 2-4 weeks.
3. **Choose from the listed methods:**
   - phone calls, placed multiple times and at different times of day
   - certified mail
   - email, if the institutional review board (IRB) permits it
   - text message, if permitted
   - the participant's emergency contact person, per consent
   - a query to site staff or coordinators
   - a check of medical records for recent visits
4. **Record every attempt.** The study records must show four things for each one: date, time, method and outcome.
5. **Hold off on the "withdrawn" label.** The skill warns against treating a participant as withdrawn when there are no documented contact attempts.
6. **Do not replace the participant by default.** An LTFU participant is replaced only when the protocol specifies replacement.

Three of the methods carry conditions on their use. Email depends on IRB permission, text messaging must be permitted, and reaching the emergency contact depends on the consent.

Protocols produced by the skill are preliminary, and its disclaimers say they are not medical, legal or regulatory advice.